A copywriter on deadline keeps seeing cards in Slack threads labeled "From Claude, only you can see this", each offering to do something for him. He clicks **No thanks** every time and wants a break without taking the offers away from his teammates.

These cards are Claude Tag's private suggestions, and one person can pause them for themselves. He opens the **⋯** menu on a suggestion and selects **Mute for a week**. The channel's Configure page opens and mutes suggestions for him for 7 days. The mute covers every channel of his organization, not only the one he clicked in, and other people still get their suggestions.

If the deadline passes early and he wants the offers back, he selects **Unmute** in the "Suggestions muted for you" bar, which appears on any channel's Configure page.